**An Opus default for a conference-logistics tool**

Organizers of academic conferences want help filling out venue and catering request forms online. The developer set Claude Opus 5.6 as the default for the agent that does this, then learned that the product must ship on Microsoft Foundry (hosted on Azure) as well as on both of its current platforms, Amazon Bedrock (bedrock-runtime) and Claude Platform on AWS.

Form filling runs through the browser use tool, the `browser_toolset_20260801` client toolset in a Messages API request. For this tool, Claude Opus 5.6 appears on the lists for Amazon Bedrock (bedrock-runtime) and Claude Platform on AWS, but not on the list for Microsoft Foundry (hosted on Azure). Claude Opus 5.5, Claude Opus 5, and Claude Opus 4.8 appear on all three. He can make Claude Opus 5.5 the shared default, or keep Claude Opus 5.6 on the two AWS platforms only.